**Q: Our Claude Enterprise MCP tunnel is already running on a setup token, and we now want to move to our own server certificate. Can I just flip a setting on the live install?**

Changing the certificate option on a running install works by replacement: a second install takes the place of the first. Plan the move as a new install of the tunnel stack that uses the option you want.

The rule covers changes among the three options, which are setup token, your own certificate authority (CA), and your own server certificate. For the move you describe, you would create the CA, have an Owner or Primary Owner add it in claude.ai, and issue and renew the proxy's server certificate yourself.